**Adding a repository under its old name in Claude Tag**

After a repository has been renamed, its old name no longer works as a new entry in a Claude Tag Bundle's repository list. The Claude Tag API, which is in beta and open only to Claude Enterprise organizations, rejects such a request with status `400`. The response supplies the name to use in `error.details.current_names`, so the fix is to swap that name in and resend the list. To recognize this case, check `error.details.error_code` for the value `repository_renamed`.